**Fast mode availability and Claude Opus 5.6 errors**

Fast mode is requested with this setting:

```text
speed: "fast"
```

Whether a Claude Opus 5.6 request carrying it succeeds depends on fast mode being available for that request. Where it isn't, the API returns an error. This is one of the changes that can break code written for Claude Opus 5.5, so look up fast mode's availability ahead of the switch and revise the requests that ask for it.